Some auto mode classifier entries can be seen but not edited from inside a Claude Code CLI session: those supplied by managed settings or passed with the `--settings` flag. Whatever you do edit there is written to `~/.claude/settings.json`. This is how the **Auto mode** tab of the `/permissions` command behaves, and it shows up only when auto mode, the mode where a classifier checks tool calls, is available to the session.